**Three assumptions to drop when building Sign in with Claude**

Sign in with Claude is in beta. Each belief below sounds reasonable and produces a faulty integration.

**"The `state` value matched, so the person at the app approved."** `state` is the random value your code stores before redirecting to `auth.claude.com` and compares on return. A match doesn't reveal who clicked approve. Someone can begin a sign-in, pass the link to another person and receive that person's identity once they approve. An app that waits for a result therefore must not collect it from a back end that took the callback, whether by polling or another channel. It completes the sign-in on the device that started it.

**"The database returned a row, so the email belongs to this user."** A case-insensitive lookup on the ID token's `email` claim only produces candidates. Databases might treat different addresses as equal, and trusting such a row could open another person's account. Compare each candidate with the claim in your own code: lowercase the letters A to Z and no others in both strings, then demand that the full addresses are identical. Avoid built-in case functions for this, because they might alter other letters too.

**"Approving the app on Claude's side is enough to create an account."** When no account has the address, the user must first be shown your own terms and your privacy policy. Maintaining that policy is an obligation under Section 2 of the Linked Identity Terms, and it has to cover Sign-In Data, such as the user's name and email address. Account creation comes after you present both documents.